Without preinstalled programs, Claude Desktop supplies what an SSH remote session needs by uploading the remote server and Claude Code to the SSH user's home directory on the host. This is the behavior until the `sshHostProgramsPreinstalled` key is turned on through device management, and it requires a home directory that the user can write to and run programs from. Someone looking for those uploaded copies finds them in two locations: `~/.claude/remote/srv/` and `~/.claude/remote/ccd-cli/`.